Players ask a board game rules bot narrow questions, such as how trading works, and want to see the exact rule behind the answer. The developer tried prompting Claude for shorter references, but the cited passages stayed long.

Citation precision in the Claude Messages API comes from how content is divided. The rulebook is sent in a `search_result` content block, which holds your own citable text in a `content` array, and Claude cites whole text blocks, never substrings inside one. Smaller, focused blocks give finer citation boundaries:

```json
{
  "type": "search_result",
  "source": "rulebook",
  "title": "Game Rules",
  "content": [
    {"type": "text", "text": "Trading: Players may trade only on their own turn."},
    {"type": "text", "text": "Scoring: Each completed route is worth two points."}
  ],
  "citations": { "enabled": true }
}
```

With one rule per block, a citation can cover only the trading rule, and its `cited_text` contains that sentence alone.